**Q: I'm new to this and a bit puzzled. Why would the way an AI comes across help it actually fix a customer's problem? Did Lyft see any practical effect?**

Lyft reported one: customers shared more. Elyse Hovanesian, Product Lead for AI in Support at Lyft, described the effect in Anthropic's case study on Lyft's Claude-powered support assistant. "Claude's personality is really what stuck out to me," she said. "It felt organic. Our customers were conversing more and opening up about the issues they were having, which then enabled us to solve them better." In her account, riders and drivers talked more openly about what had gone wrong, and that openness let Lyft resolve their issues more effectively.